A social platform with a tight budget and 1 billion 100-character posts a month has to weigh data size when it picks a Claude model for moderation. Anthropic's estimate for a smaller, cost-effective model puts input at $2,860 and output at $750, for a monthly total of $3,610 USD. The rates behind it are $0.10 and $0.50 per million input and output tokens, and real spending might differ. Those numbers belong to Claude Haiku 5.5, an excellent choice where cost is a concern.